**Q: I figured that leaving `enabled` out of my Claude Tag channel config is the neutral choice, since Claude just stays however it is now. Am I missing something?**

You are: omitting it is not neutral. With the `anthropic_beta_claude_tag_slack_channel` resource in the Anthropic Terraform provider, leaving `enabled` out of `settings` clears the stored value, and the channel inherits it instead. That can flip the state in either direction, turning Claude on in a channel where it was off, or off in a channel where it was on. Claude is on when nothing sets `enabled`, so clearing a stored `false` can turn it on.

The provider's documentation advises setting `enabled` to the value you want. To keep Claude off in the channel:

```terraform
settings = {
  enabled = false
}
```